A `409` without an error code from the Claude Tag API (beta, Claude Enterprise only) signals that something else changed or removed the resource while your request ran. Read the resource again, and resend the change if you still need it. The status covers only that overlap: a change that finishes between your read and your write doesn't cause a `409`.